# Continuing in Claude Code after a Claude session expires

An expired Claude session stops you from continuing in Claude Code until you sign in once more. The command for a fresh sign-in is:

```bash
claude auth login
```

After signing in with it, you can carry on. Claude Code announces the expiry, and names the same command, in the warning `Your Claude session has expired. Sign in again to continue (claude auth login).`